**Session (Claude Agent SDK)**

A session in the Claude Agent SDK is the conversation history that the SDK builds up while an agent works. It holds four kinds of content: the prompt you sent, every tool call the agent made, every tool result that came back, and every response. The SDK saves the session to disk automatically, so an application can return to that conversation later without writing its own storage step.